Searching for a company, a person, a funding record or a deal, and retrieving profiles, financials or contacts, are the tasks covered by one group of 17 tools in the Claude marketplace. Those tools use MCP, the Model Context Protocol, and draw on PrivCo's private-company intelligence. They are delivered to Claude as part of the plugin called PrivCo Data.